It is the last week of the quarter, and Tomás, a sales director at a logistics firm, has three chores waiting. He must estimate what his team's open opportunities will bring in, decide which new prospects deserve follow-up, and move several opportunities to their next step in the sales process.

The HubSpot integration for Claude covers each of these. According to its listing in the Claude marketplace, it lets users forecast pipeline, qualify leads and update deal stages "in seconds"; the speed is the listing's own claim. Pipeline here means the set of open deals, and a deal stage is the step a deal has reached. Because the integration brings HubSpot customer context into Claude, Tomás can do all three tasks there.